# How to Test a Rust MCP Client Before Using the Real Anthropic API

The client from the Rust version of the Model Context Protocol (MCP) tutorial "Build an MCP client" can be checked in stages.

**1. Supply a server command.** Everything after the program name is taken as the command that starts the MCP server:

```bash
cargo run -- python path/to/server.py
```

Running with no arguments prints `Usage: cargo run -- <server_script_or_binary> [args...]` and exits with status 1.

**2. Connect without a key.** Connecting to a server and listing its tools requires no credentials; only querying Claude does. With `ANTHROPIC_API_KEY` unset or empty, the client connects, lists the tools, prints instructions that include `export ANTHROPIC_API_KEY=your-api-key-here`, and exits instead of failing. The Python and TypeScript clients behave the same way. An empty value counts as unset, so this command takes that path:

```bash
ANTHROPIC_API_KEY= cargo run -- python path/to/server.py
```

**3. Create `.env` only if you want one.** The entry point loads it with `let _ = dotenvy::dotenv();` and discards the result. The file is optional because the key can come from the environment, so a missing `.env` does not stop the run.

**4. Redirect model requests to a stand-in.** Setting `ANTHROPIC_BASE_URL` overrides the Anthropic endpoint, letting the client post to a local stand-in for the API. The address below is only an example, and a non-empty key is still needed to reach the chat loop:

```bash
export ANTHROPIC_BASE_URL=http://localhost:8080
```